A developer optimizing a Claude-driven product-description writer for an online furniture store opens his eval report and sees one score per round. His manager wants to know whether the cheaper variant also got faster, and the page doesn't say.

He is looking at the lite report from the `/claude-api hillclimb` workflow, the loop that changes a Claude app and re-runs a fixed eval each round. The workflow has two report versions, a full viewer and a lite one, and the lite report shows only the primary metric. In that setup the markdown status table is what carries the guardrail, performance, `$/run` and `spend` columns. The table has one row per round and sits at the top of `narrative.md`. With the lite report it is also pasted in chat under each round's one-line headline. The answer for his manager is in that table's `s/turn` and `$/run` columns.